Illustrators on a portfolio community have started a thread titled "Who decides, and how?" Similar critiques get different rulings depending on which volunteer is on duty, and a removed comment leaves only the word "removed". The developer needs rulings that match each other and come with reasons.

Claude suits content moderation with both requirements. For consistency, its advanced reasoning capabilities let it interpret complex moderation guidelines and apply them uniformly. That helps ensure fair treatment of all content and reduces the risk of inconsistent or biased decisions that undermine user trust. For explanation, Claude can generate detailed, coherent justifications for users or regulators, which supports trust and accountability.

Using the Claude API, the developer writes a prompt that defines the community's guidelines and categories and asks for a justification with the decision. The justification can then replace the bare "removed" notice.